"Does our policy cover this?" a marketing lead asks the privacy program manager, pointing at a campaign plan. The manager has Anthropic's privacy-legal plugin installed, from the anthropics/claude-for-legal repository, and wonders which part of it fits that question.

The policy-monitor skill is written for it. Its description lists the requests it is intended for: "does our policy cover this", "we want to start doing X — does the policy need updating", "run the policy monitor" and "policy sweep". It also applies when someone wants to find where the privacy policy no longer matches what the team actually does. These requests all compare the policy with practice, whether proposed or already under way. The manager can run `/privacy-legal:policy-monitor` followed by a description of the campaign, or run it with no argument to sweep saved work for mismatches.